A checkout assistant records a discount that is either a promo code or an amount. The developer ported a schema that expresses the choice with `oneOf`, and the Claude API answered with a 400 error.

Claude structured outputs express alternatives with `anyOf`. Both `oneOf` and `not` are unsupported and return a 400 error, so the fix is to swap the keyword:

```json
{
  "description": "Promo code or amount off",
  "anyOf": [
    { "type": "string" },
    { "type": "number" }
  ]
}
```

Placement matters too. An `anyOf` in the same schema object as keywords such as `type` or `properties` also returns a 400 error, which is why each `type` above sits inside its own branch. Annotations such as `title` and `description` are fine beside it. The rule holds for JSON outputs and for tools marked `strict: true`.